A pet grooming scheduler is consolidating AWS accounts, and its Claude workspace has to write to a different Amazon S3 bucket. The migration script frees the old bucket first "to avoid conflicts."

That order is wrong for customer-owned storage in Enterprise Frontier Safeguards (EFS, in beta). Detaching the old bucket first can send new Sealed Safety Data to Anthropic-managed storage. With the Admin API, register the new bucket, activate it, then send the attach request with the new ID while the old bucket is still attached. If `transcripts_storage` names the old bucket, change it in that same request. In Python, with `new_id` holding the new bucket's External Storage ID:

```python
client.beta.organization.workspaces.update(
    "wrkspc_01JwQvzr7rXLA5AGx3HKfFUJ",
    inference_data_privacy={
        "safeguards_storage": {"type": "external", "external_storage_id": new_id},
        "transcripts_storage": {"type": "external", "external_storage_id": new_id},
        "human_review": {"type": "disabled"},
    },
    betas=["efs-2026-10-01"],
)
```

Here `client` is `anthropic.Anthropic()`.